It is peak season for a wedding-planning platform, and a vendor's account has just been flagged by Anthropic. The on-call developer has a finger on the switch that disables the vendor's proposal writer entirely.

First he should read the vendor's user profile, the Claude Platform record for that end customer, with `GET /v1/user_profiles/{id}`. Suppose `enforcement_status` is `restricted`, meaning at least one action is open and none is a ban. The next field to check is `expires_at` on the entry in `enforcement_actions`, which gives the time the action ends by itself, or `null` if it has no end date.

When a restriction has an end date, the platform doesn't need to stop serving that end customer. A restriction of that kind might cover only some models. Anthropic can still refuse some of the vendor's requests until it ends.